**Why reads pass and edits prompt in Claude Code**

Claude greps through a project and opens files with no interruption, then stops for approval before it edits one. That pattern is how Claude Code behaves in Manual mode. The freedom to read holds only inside the working directory and any additional directories. Edits and writes wait for your answer, apart from certain files that include Claude Code's own plan and auto memory files. Other permission modes change which of these actions ask you.